Present on Claude Platform on AWS yet missing from both Amazon Bedrock and Azure-hosted Microsoft Foundry: exactly two models fit that pattern for keeping thinking valid after the API compacts older messages into a summary. The pair can also be used for this Messages API beta, called compaction and preserved thinking, on Anthropic-hosted Microsoft Foundry, Claude Models on Google Cloud (Google managed), and the Claude API. They are Claude Fable 5.2 and Claude Opus 5.6.